A lawyer at a large company receives document demands every month and rebuilds each response from old files, copying the same objections and formatting by hand. The Subpoena Response Tool, which PwC built for the Claude for Legal gallery, targets this repetition. It is an artifact, one of the interactive tools that teams use and share in Claude. It takes the team's own precedents, standard objections and templates and turns them into automated, audit-ready first drafts. The stated aim is to let lawyers concentrate on the complex issues while responding faster. Like the other partner-built artifacts in the gallery, it is there for legal professionals to discover, test and adapt to their work.